Rafael, a data analyst turned hobby developer, writes terse Python by habit. For an assistant he is building on the Claude API, he drafted a helper called `dt` with one parameter, `f`, which returns the time. He asks a friend whether the names matter when the caller is Claude.

They do. His helper is a tool function, meaning a Python function that is executed when Claude decides it needs extra information. A best practice for tool functions is to use descriptive names, and it covers two things: the function name and the parameter names should both clearly indicate their purpose. A version with the same job and better names begins like this:

```python
def get_current_datetime(date_format="%Y-%m-%d %H:%M:%S"):
```

Here `get_current_datetime` states what the function returns, and `date_format` states what the parameter controls.